**Q: I'm new to Anthropic's Small Business plugin. If I ask the outreach-composer skill for a dozen intro emails, it starts drafting right away, doesn't it?**

Not if it hasn't learned your voice yet. The skill tells Claude to read the shared voice profile first. If that profile is empty, Claude is meant to ask for samples before writing, as in this example from the skill's gotchas file: "Before I write anything, I want to sound like you. Can I read your last 20 sent emails to customers? Or paste me three you were happy with."

The file's reasoning is that trust is won or lost on the first draft. A generically competent email confirms an owner's fear of sounding like a bot, and the owner returns to writing by hand. Every later draft inherits what that one extra step captures.